**Q: I'm new to this, and my organism is neither mouse nor human. Can I still run QC with the single-cell-rna-qc skill, and what do I have to change?**

You can, after adjusting the gene name patterns. The scverse QC guidelines for this skill, which ships in Anthropic's bio-research plugin, spell out mitochondrial, ribosomal and hemoglobin gene patterns for mouse and human only, for example `mt-*` for mouse mitochondrial genes and `MT-*` for human ones. For any other species, the guidelines say to edit the patterns in the script so that they match your organism's gene nomenclature. To find the correct prefixes, they tell you to consult Ensembl or your reference annotation.